**Setup instructions for a plugin that users enable on claude.ai**

Setup instructions that send users to claude.ai to switch on a Claude Code plugin should cover the plugins it depends on as well. Users can enable each dependency on claude.ai, or they can install it from its marketplace. The claude.ai option has a limit: Claude Code accepts a claude.ai plugin as satisfying a dependency entry only if the plugin declaring that entry is itself loaded from claude.ai, under the identifier `<name>@synced`.